# Why a plugin's hooks can go missing in a Claude Desktop SSH session

An SSH session in Claude Desktop is a session in which Claude Code runs on a remote machine that Desktop reaches over SSH. Desktop copies plugins from your computer to that machine. A plugin can include hooks, which run commands and which some organizations use to block actions.

The copy is not always complete. Desktop can leave a plugin's hooks out when it transfers the plugin, and a hook that was left out does not run in SSH sessions. Windows is one case: if either your computer or the remote machine runs Windows, Desktop omits the hooks. Seeing a plugin on the remote machine therefore does not prove that its hooks are active there.

## Hooks that block actions

An omitted hook blocks nothing. If your organization depends on a hook to stop certain actions, ask your administrator to define that hook on the remote machine itself.

## Who makes the fix

When no message in the session points to a specific repair, the plugin's origin decides who acts.

A plugin supplied by your organization goes to the organization's administrator, who defines the hook on the remote machine.

For any other plugin, you can install it on the remote machine yourself, which lets its hooks run in SSH sessions. Two exceptions apply. The first is a hook that your organization relies on to block actions, which belongs with the administrator as described above. The second is an organization that limits hooks. In that situation, ask the administrator to add the hook to managed settings instead of installing the plugin.